**There's a `401` in my `mcp-proxy` log, so I figure the MCP tunnel's auth is broken. Should I reinstall?**

Check the timing first. For a Claude Enterprise MCP tunnel, a `401` logged before the user signs in is normal. The `status` field of a `request completed` line from `mcp-proxy` (the stack's proxy) is your MCP server's response, and it reads as follows:

* `200` or `202` at the time of the request: the tunnel is working.
* `401` before sign-in: expected.
* Any other status for the call, or no line at all: something failed, and you need to find where the request failed.

Have the member sign in with **Connect**, ask Claude to use a tool, and read the line whose `request_host` matches the connector's hostname.